The Claude Code Analytics API, the `/v1/organizations/usage_report/claude_code` endpoint for daily aggregated Claude Code metrics, is available on the Claude API. Customers using Claude Platform on AWS take a different route to their figures: they view Claude Code usage on the **Usage** page in the Claude Console instead of calling this endpoint.